A backend lead at a small logistics company is setting up a coding agent with Terraform and wants a short sample of the rules a pull request should meet before review. Anthropic's `terraform-provider-anthropic` GitHub repository has one in its Claude Managed Agents `coding-agent` example, a configuration that creates an agent with MCP servers, a vault, a skill, a memory store, and a custom tool. The sample file is `examples/managed-agents/coding-agent/backend-conventions/CHECKLIST.md`, and it reads:

```markdown
# PR checklist
1. `pnpm lint && pnpm test` is green locally.
2. New behaviour has a test that fails without the change.
3. The PR description says why, not just what.
```

The first item requires both the lint and test commands to pass on the author's machine. The second asks for a test that breaks if the change is removed. The third asks the description to give the reason for the change.